Making institutional-quality portfolio analytics accessible to more financial advisors is the goal that one firm gave for working with Anthropic. Citing increasingly complex client needs and an accelerating pace of change across markets and technology, it said wider access to its portfolio intelligence and asset allocation expertise would help advisors scale, construct better portfolios and devote more time to client relationships. The firm is BlackRock, quoted on Anthropic's page for Claude for Financial Advisors.